Missing tools in a Claude Managed Agents session can trace back to an override that was written as if it were an addition. Claude Managed Agents performs no merge: whatever value is supplied for a field becomes the whole value for that session. The Python SDK request below leaves the session with `new_tool` alone. The fix is to send the session's complete tool set in the `tools` field of `agent_with_overrides`, the per-session form of the `agent` parameter.

```python
session = client.beta.sessions.create(
    agent={
        "type": "agent_with_overrides",
        "id": agent.id,
        "tools": [new_tool],  # the agent's own tools are not added
    },
    environment_id=environment_id,
)
```